**Q: We allowlist a whole in-process MCP server in the TypeScript Agent SDK, but one tool should still prompt. Does `always_ask` guarantee that our callback sees every call?**

It overrides the allowlist, with exceptions. Setting `permission_policy: "always_ask"` in the tool's `McpServerToolPolicy` entry (Agent SDK v0.3.301 or later, Claude Code v2.1.301 or later) makes each of Claude's calls need approval, even when an `allowedTools` entry or allow rule covers the tool. The call goes to your `canUseTool` callback or `permissionPromptToolName` tool unless it is decided earlier:

* A mod in a plugin you load can approve it.
* `dontAsk` mode denies it unless a mod approved it.
* `auto`, `plan` and `bypassPermissions` modes can approve it before your callback runs.

A mod's own call to the tool can also run without your approval.